# Performance work in the Anthropic Ruby SDK, December 2026

Three releases of anthropic-sdk-ruby in the first half of December 2026 listed performance improvements. One of them also changed what a request can contain, so they are worth telling apart.

The first was 2.16.0 (2026-12-01), in which the client decoded large streaming events faster. Its feature additions were support for Claude Managed Agents on Amazon Bedrock and the `storage_not_ready` error code.

Next came 2.18.0 (2026-12-07), with two improvements around JSON schemas. Converting model classes and tools to JSON schemas became faster. Tracing, which had made a deep copy of a structured-output request's JSON schema on every call, stopped doing so.

The third, 2.21.0 (2026-12-14), concerned model classes, the Ruby classes given as `output_config[:format]` (or as the deprecated `output_format`) to describe structured output. The SDK's helpers began to conform such a class's output schema once. From that release, the schema sent equals the return value of `Model.to_json_schema`, and a class with its own `to_json_schema` override has that result sent as returned.

Removing the repeated work had a visible side effect for a narrow group of schemas. Where a second pass used to change the schema again, the one-pass version is what goes out. Being in that group takes either a hand-written structural keyword, for example `all_of:` or `type:` among a field's options, or a field type that the developer defined.